**Q: My check keeps saying "Code review not repeated — earlier findings still open". I resolved the thread, pushed, and it still says that. What now?**

That title on the **Claude Code Review** check run means Code Review, Claude's managed review service for GitHub pull requests, kept an earlier review's result. Two actions normally start a new review: pushing a fix for an open Important finding (a bug to fix before merging), or resolving that finding's thread and pushing again.

Since you tried the second one, see whether Claude Approvals reopened the thread. When it does, the title stays after your next push. From there, either push a fix, or ask someone whose resolve counts to resolve the thread and then push again.